The API tracing page, `https://platform.claude.com/docs/en/manage-claude/opentelemetry/api.md`, is Claude Platform's documentation for OpenTelemetry API tracing. It covers six topics: adding a destination, workspace selection, `traceparent` propagation, delivery rules, limits, and delivery errors. The part on adding a destination includes both routes, the Admin API and the Console.